The **Safety Case and Transcript storage** setting controls the readable side of Enterprise Frontier Safeguards (EFS, beta) on Claude Platform on AWS: it picks the bucket where Anthropic puts Transcripts and Safety Cases for your team. EFS requires a bucket here regardless of any optional label in the Claude Console. Leaving it blank might make the save fail, or might keep Anthropic Human Review on. After a bucket is saved, the setting can't be emptied while the workspace remains on EFS, and a move to a different bucket starts with asking your Anthropic account team.